# Help desk questions about getting started with Claude for Outlook

**I installed Claude for Outlook a minute ago. Where is the button?**
Select or open a message before you look, then check the spot where your particular Outlook client places the Claude button. In desktop Outlook the add-in may take a while to show, so restart the app if you still cannot find it.

**I read my Gmail in Outlook. Will the add-in work with it?**
No. Gmail accounts are unsupported, as are Yahoo, iCloud, IMAP, and POP accounts. Claude for Outlook requires a mailbox on Exchange Online.

**The add-in installed without errors. Does that mean my Claude plan includes it?**
A successful install does not prove that. Someone on the Free plan can install the add-in but cannot finish signing in, because the Free plan does not include it. Pro, Max, Team, and Enterprise plans do. It is also generally available through a third-party platform, where no Claude account is needed.

**How would I recognize the Free plan problem?**
After you select "Connect" on the page in your browser, that page names the plans that include the add-in and links to the upgrade page. Meanwhile the Claude pane in Outlook keeps displaying your sign-in code until it expires.

**My personal account is Free, but I am in my company's Enterprise organization. Must I pay for an upgrade?**
You do not need to. Anyone who also belongs to an organization on a Team or Enterprise plan can select "Try a different account" on the browser page, pick that organization, and select "Connect" again.